Having signed up for nothing beyond Azure, the developer of a wedding-planning checklist app assumes that Microsoft's agreements are the only ones covering the Claude calls he just added through Microsoft Foundry. His co-founder asks whether Anthropic is part of the arrangement at all.

It is. For Claude in Microsoft Foundry, Anthropic acts as an independent processor for Microsoft. Customers who use Claude through Foundry are subject to Anthropic's data use terms, published at https://www.anthropic.com/legal, and Anthropic provides its safety and data commitments. Paying through the Azure Marketplace does not remove those terms, so the developer reads them along with his Azure paperwork.

One further step applies to some customers: anyone with data retention or HIPAA requirements should read Anthropic's guidance on data handling for Claude in Microsoft Foundry before sending any data.